One click is enough to turn an agent on in Slack, and the same agent can run either on a schedule or when an event triggers it. Each agent can also carry its own connectors, skills and subagents. These options belong to Runlayer Agents, the part of Runlayer used to build governed agents. Runlayer is an AI security and enablement platform powered by Claude and listed in the Claude Marketplace.